**Where are the step-by-step instructions for each task in the initiating-coverage skill? The main SKILL.md doesn't seem to hold all of them.**

They sit in separate reference files, an arrangement meant to keep the skill lean. The initiating-coverage skill, found in the equity-research plugin of Anthropic's financial-services GitHub repository, creates equity research initiation reports through five tasks and has one reference file for each:

- `references/task1-company-research.md` holds the company research workflow.
- `references/task2-financial-modeling.md` holds the financial modeling workflow.
- `references/task3-valuation.md` covers valuation methodology.
- `references/task4-chart-generation.md` holds the chart generation workflow.
- `references/task5-report-assembly.md` holds the report writing workflow.

Claude is told to read the matching file at the start of a task for its detailed instructions.